A materials scientist has joined a new employer and brings two questions to the helpdesk. Who decides which network destinations her standalone Claude Science desktop app may reach? And can the work that sits on her laptop under an older sign-in be moved into her new account?

The helpdesk technician finds both answers in the Compliance API's effective organization settings, at `GET /v1/compliance/organizations/{organization_id}/settings`.

For the first question he reads `claude_science_managed_network_allowlist_enabled`. True means that the organization manages the network allowlist for the standalone app. False means that each member manages their own allowlist, so the scientist would maintain hers herself.

For the second he reads `claude_science_local_work_import_enabled`. It reports whether members can import Claude Science work into their account in the organization, and it applies to work saved on their computer under another sign-in. Neither value reflects limits from a member's role.